**I assumed the token for my MCP server goes in the agent definition, but I don't see where. What am I missing? (Claude Managed Agents, Ruby)**

The agent definition carries no auth for MCP servers. It only declares the server in `mcp_servers`. Credentials for that server's URL live in a vault, a credential store that each session attaches through `vault_ids`. With the Ruby SDK's beta namespace, and `environment` and `vault` already created:

```ruby
agent = client.beta.agents.create(
  name: "GitHub Assistant",
  model: :"claude-opus-5-6",
  mcp_servers: [
    {type: "url", name: "github", url: "https://api.githubcopilot.com/mcp/"}
  ],
  tools: [
    {type: "mcp_toolset", mcp_server_name: "github"}
  ]
)

session = client.beta.sessions.create(
  agent: {type: "agent", id: agent.id, version: agent.version},
  environment_id: environment.id,
  async_tools: {type: "enabled"},
  vault_ids: [vault.id]
)
```

`vault_ids` is an array, so `client.beta.sessions.create` can attach one vault or several.